**Q: Our company's knowledge is scattered over email, shared drives and chat threads. Can Claude see any of that, or would people be pasting things in all day? And can we use it in our office apps?**

Enterprises can connect Claude to the tools where that material lives. Anthropic's Claude enterprise solutions page names Gmail, Google Drive and Slack, "and more," as tools that can be connected to give Claude context from across a company's stack. Claude can also be used directly inside Microsoft 365 or with Google Chrome. These are two separate arrangements: connections bring context from other systems to Claude, while the Microsoft 365 and Google Chrome options put Claude where people already work.